A feature collision, as defined by the Configuration Interaction Audit in the Claude Security plugin for Claude Code, involves two features that are enabled independently. The initialization or resource choices of one make the other unusable or unverified, yet the affected feature's code stays reachable. It is one of eight option-interaction patterns that this stage of the attack-surface-analysis skill tells Claude to check.